**Do I have to deploy two copies of my service, one for ZDR customers and one for everyone else?**

One workload can handle both groups. It looks up each end customer in your zero data retention (ZDR) eligibility results and picks the workspace for that request.

How it selects the workspace depends on the platform. On the Claude API, the workload holds a credential for every workspace it uses, for example a service account's federated token. On Claude Platform on AWS and Claude Models on Google Cloud (Anthropic managed), each request names its workspace instead.

Some resources are scoped to a workspace, and a workload that changes workspaces can't reach those resources in its old one. Find out which resources are workspace-scoped before you switch.